`cmek_feature_unsupported` is an HTTP 400 error in the beta Claude Code Managed Settings API. It means that the stored settings document currently cannot be read or replaced. The organization can contact support. If it no longer needs those settings, it can instead delete the RBAC Group's settings or clear the default settings. The error's `details` object has the type `BetaCMEKFeatureUnsupportedErrorDetails`.